Guests message a hotel concierge bot that runs on Claude Mythos 5.1 and inserts operator notes as mid-conversation `role: "system"` messages. When a request returns a 400 refusing a `thinking` block, the bot cuts reasoning from that block onward and retries. For this history that cut is too small.

The 400 comes from preserved thinking, the Claude API check of each thinking block against the conversation that produced it. Ordinarily a strip-and-retry removes a trailing run: the rejected block and all thinking after it. The exception is a history that holds `role: "system"` messages or two messages in a row with the same role. There, every thinking block is stripped, and the concierge bot falls under that rule.

Whichever strip applies, the bot must persist that it happened, so later requests send the same stripped history instead of the refused blocks.